**Do edits to a deployment propagate live to sessions it has already launched?**

Not for `budget` or `async_tools`. A Claude Managed Agents scheduled deployment (beta) hands those two values to each session at the moment the session starts, and the session keeps them from then on.

Suppose tonight's run began at 8 PM and you lower the deployment's budget at 8:10. Tonight's session still has its original cap, and the lower one takes effect for runs started afterward. Switching `async_tools` on or off works the same way, applying from the next run.

When the running session's cap is what you need to adjust, make that change through the session itself, since updating the deployment won't reach it.